**Any concrete marketing results from Cyera's Claude rollout?**

Joe Tustin, Cyera's Principal Technologist for Applied AI, gave one from an event in New York. Marketing leadership queried all of Salesforce for the tri-state area, covering every opportunity and every contact, and built a list of 3,500 people who fit the target demographic. They then reached out to every salesperson with that person's list. By Tustin's account, attendee confirmations went from maybe 105 to over 400 in one day. He also said this was now reported publicly in the Slack channel for the event.